# Triage logic for the EFS verify role failure, written as pseudocode

In Enterprise Frontier Safeguards (EFS, in beta), **Test setup** checks an Amazon S3 bucket that you connected as customer-owned storage. This outline covers a CloudFormation deploy where the first failed check begins "Anthropic could not assume the verify role". It applies when the IAM roles don't have fixed names such as `anthropic-efs-ingest`, or when the bucket has passed the test before. The "dialog" is **Connect storage** in the Claude Console.

```text
if you changed RoleDigest in the dialog's command:
    open the stack whose deploy succeeded
    read Created time (Stack info) and BucketName (Outputs)

    if Created time is your first deploy for this bucket:
        delete the stack          # bucket and KMS key remain
        delete that unused bucket
        delete any failed stack with the name in the dialog's command
        run the dialog's command with the dialog's file
    else if stack is older and shows another bucket:
        leave it alone
        run the dialog's command for this bucket
    else if stack is older and shows this bucket:
        run nothing more
        contact your Anthropic account team at once

if you changed the bucket name:
    tell your Anthropic account team

if the AWS setup and the command are both correct:
    look for an AWS organization policy that blocks Anthropic
```

The third stack branch is the urgent one, because it means the deploy modified another bucket's stack. Read both values before deleting anything, since only the first branch calls for deletion.

A long list of failed checks doesn't imply many faults. A single organization policy that refuses Anthropic can produce all of them, and in that case the setup files need no edits.

Once a fix is in, click **Test again**. With the dialog closed, the route is **Finish setup** in **Storage destinations**, followed by **Test setup**. Your Anthropic account team should hear about a test that still fails.